**Why a shared secret can't show who made a request**

Picture a company on a Team or Enterprise plan whose MCP server books meeting rooms through the Claude app. If every request arrives with an identical secret, the server can block outsiders but can't tell who made each booking. That's how the API key option works on these plans: an Owner enters a single API key in the Claude app for all members to share. Treat the key as a barrier against outsiders and never as a way to identify an individual. Identifying each person takes OAuth.